New embeddings for the tech news articles in the Claude Cookbook's MongoDB tutorial (March 6, 2024) are made with a VoyageAI embedding model, after the dataset's original embedding column is dropped. Reaching VoyageAI's suite of embedding models from Python requires a VoyageAI API key, one of the three credentials that this retrieval-augmented generation (RAG) notebook asks for, plus a client library. The official Python client for that job is the `voyageai` package.